**Q: Claude Cowork is tidying a folder on my computer and asked to delete one old draft. If I click Allow, that only covers this one file, and I can get it back later, correct?**

Neither part holds. When Claude works in a local folder through Cowork in Claude Desktop and asks to permanently delete files, clicking **Allow** grants the permission for the whole folder. It lasts for the rest of the session and includes files other than the one Claude named in its request.

The deletion is also permanent, because deleted files can't be restored. Before approving the request for that old draft, consider everything else stored in the same folder, since your approval would let Claude delete those files during the session as well.